An outdoor-events planner built in Java already has a `WeatherService` class wrapping a forecast provider. The team wants Claude's weather questions answered by that existing object, and was considering a static global just to reach it.

In the Claude Java SDK's tool runner (beta), a `BetaRunnableTool` pairs an input class with the function that executes on each call from Claude. That function is a lambda, so it can refer to application objects in scope, whether an API wrapper, a database client or this service.

```java
@JsonClassDescription("Get the current weather in a given location")
static class GetWeather {
    @JsonPropertyDescription("The city and state, e.g. San Francisco, CA")
    public String location;

    @JsonPropertyDescription("Temperature unit, either 'celsius' or 'fahrenheit'")
    public String unit;
}

WeatherService weatherService = new WeatherService();

BetaRunnableTool getWeather = BetaRunnableTool.of(
    GetWeather.class,
    input -> BetaToolResultBlockParam.Content.ofString(
        weatherService.currentWeather(input.location, input.unit)));
```

The input class holds only Claude's arguments; `currentWeather` returns a `String`, which `ofString()` wraps as the tool result.